**Briefing: Canva Rate Limits in the social-content-engine Skill**

**Subject.** How the social-content-engine skill, in Anthropic's small-business plugin, manages Canva's rate limit, as shown in its worked example for the sample HVAC company Okonkwo Mechanical.

**The limit and the load.** According to the example, Canva allows 100 requests a minute. The July batch has 6 calendar rows going through Canva. At the default of 3 candidates (design options) per row, that makes 18 designs and roughly 90 API calls. Claude lays these figures out as a generation budget and asks to proceed before generating anything. Once the owner agrees, 3 per row is locked for the session.

**Pacing.** Rows are generated one at a time, with a 30-second pause before the next begins.

**First error.** Canva returns a rate-limit error at row 4, the first of the session. Claude waits 60 seconds and retries that one candidate, and the retry works. The owner hears nothing about it, on the reasoning that a transient spike takes a minute and needs no decision.

**Second error.** A second hit in the same session would have stopped the run. The example shows the message the owner would have received, a status report followed by three choices:

```
Canva is rate-limiting us. Where things stand:
  Generated:  posts 1-4 (12 designs)
  Remaining:  posts 5-6 (6 designs not yet generated)

  1. Drop to one candidate each for the last two — finishes now
  2. Pause and resume in an hour when quota refills
  3. Stop here and move to captions with what we have
```